**Troubleshooting: a Claude Code skill or plugin is missing in Claude Cowork**

**Symptom.** You use the Claude Code CLI, and a skill or plugin sits in the `~/.claude` directory on your machine. When you give Claude a Cowork task in the Claude apps, Claude doesn't follow the skill's steps, or the plugin's contents aren't available.

**Terms.** In the unified Claude experience, where chat and Cowork share a single conversation, a skill records how you like a task done so that Claude follows those steps each time the task comes up. A plugin is a bundle of skills and connectors for a role.

**Cause.** Cowork doesn't read the Claude Code CLI's `~/.claude` directory. It loads the connectors, skills, and plugins that are enabled for your claude.ai account. Anything that exists only in `~/.claude` isn't on that account, so Cowork doesn't load it.

**Fix.**

1. Open **Customize** in the Claude sidebar, or go to claude.ai/customize. This is where connectors, skills, and plugins are managed.
2. If the sidebar has no **Customize** entry and shows **Plugins** or **Explore** instead, open that one.
3. Add the skill or plugin there so that it's enabled for your claude.ai account.

**If it's still missing.** Consider when you added it. Cowork syncs your account's enabled connectors, skills, and plugins at session start, so compare the time you added the item with the time the session began. Editing or copying files inside `~/.claude` won't help, because Cowork doesn't look at that directory.